**Data presentation in applying-brand-guidelines**

The `applying-brand-guidelines` example skill in Anthropic's claude-cookbooks repository tells Claude how to write numbers and dates in branded documents. Thousands take comma separators. Currency follows the pattern $X,XXX.XX. Percentages carry one decimal place, as XX.X%. Dates are written Month DD, YYYY. When the data appears in a table, numbers are aligned to the right and text is aligned to the left.